`output_config.task_budget.remaining` must stay unset on a Claude SDK tool runner that uses on-demand compaction, the beta (`compact-2026-09-04`) that summarizes a conversation at your request. Java and PHP call the field `outputConfig.taskBudget.remaining`, and C# and Go call it `OutputConfig.TaskBudget.Remaining`. The runner copies the task budget into its compaction request without changing it, so a value in this field travels along, and the compaction request then returns a 400 error.